**Merge queue entries hang waiting on the Claude Approvals check. It never appears. Why?**

Check whether the Claude GitHub App has its **Merge queues** permission. An owner of your GitHub organization has to accept it. Until that happens, the commits that the GitHub merge queue creates get no **Claude Approvals** check, so wherever GitHub requires that check, the queue's entries wait.

Ask an organization owner on the GitHub side to accept the permission. With it in place, Claude Approvals still doesn't evaluate the queue's commits against your policy. It normally marks them as passed under the title **Stamped for merge queue**, or ends the check neutral with a title starting **(observe mode)** when the pull request was last evaluated in observe mode.